In a multiagent session of Claude Managed Agents on Amazon Bedrock, the coordinator has a roster of agents that it may spawn as session threads. Each member of that roster, as resolved for the session, takes the shape of a `BetaManagedAgentsBedrockSessionThreadAgent`. The beta API's name for such a session-resolved roster entry is `BetaManagedAgentsBedrockSessionRosterEntry`, which is defined as that thread agent type.